Claude Fable 5.1 tends to produce few progress updates during long tool-calling turns, meaning turns in which it makes many tool calls. Getting more updates takes two steps, in order. First, delete any instruction in your prompt that holds updates back. Second, add an explicit request for user-facing progress updates, so that the person waiting can follow what Claude Fable 5.1 is doing.